**Manual app registration for the local Microsoft 365 connector**

The local Microsoft 365 connector in Claude Desktop on 3P can use an Entra app registered by hand. Go to **Entra admin center → App registrations → New registration**, give it a **Name** such as `Claude Desktop M365 Local`, and set **Supported account types** to *Accounts in this organizational directory only*. The app also needs redirect URIs, public client flows, and Graph permissions. From its overview page, note the **Application (client) ID** and **Directory (tenant) ID**, which go into the Claude Desktop configuration.